**Check, provider and environment codes of `fast_mode_disabled_reason`**

`fast_mode_disabled_reason`, a field of the TypeScript Agent SDK's `SDKResultMessage` that needs Claude Code v2.1.219 or later, includes these codes among its values:

* `network_error`: the fast mode availability check couldn't reach `api.anthropic.com`.
* `unknown`: Claude Code couldn't determine availability.
* `pending`: the availability check hasn't completed yet.
* `not_first_party`: the session's provider doesn't offer fast mode.
* `disabled_by_env`: `CLAUDE_CODE_DISABLE_FAST_MODE` is set, or the model's region on Google Cloud's Agent Platform doesn't offer fast mode.